**Questions and answers about connecting Claude to nCino**

These answers concern the nCino MCP, the connector in the Claude marketplace that gives Claude access to an nCino environment, and they reflect what its listing states.

**Does the nCino MCP require a custom integration?**
No. The connector is built on the Model Context Protocol, the open protocol abbreviated as MCP in its name, and it connects without any custom integration code.

**Whose identity does the connection use?**
The nCino MCP authenticates with the user's nCino identity.

**Which authentication method is involved?**
Sign-in runs through OAuth 2.0. The listing names two further elements of that process, dynamic client registration and PKCE.

**Can Claude tell an administrator which sandboxes are open to them?**
Yes. An administrator can ask Claude which sandbox orgs they are able to access.

**Can it help with nCino documentation and reported problems?**
It can. Through the nCino MCP, an administrator can have Claude search nCino help documentation and also search known issues.

**What does it offer for releases?**
An administrator can review what a release contains and examine package dependencies, all by asking Claude in the conversation.